Output token counts have crept up in a physics homework helper running on `claude-fable-5-2`, although no request fails. The developer wonders whether Claude is redoing work from earlier turns.

Preserved thinking on the Claude API lets Claude read its earlier thinking blocks, and that reasoning can be lost without any error. There are five ways:

1. `thinking.block_binding.prefix_mismatch_behavior` set to `"drop_block"`, which drops invalid blocks
2. a batch item
3. a model switch
4. a move to another account
5. code that sends no thinking back

Send the beta header to make most of them visible:

```text
anthropic-beta: thinking-binding-controls-2026-08-01
```

With it, the first four each leave an entry in `input_transformations`. The fifth leaves none. To detect that one, inspect the outgoing requests and confirm that they hold `thinking` blocks.